Lucas is building the error-handling layer for a travel-booking assistant that runs on Claude and registers its customers as user profiles. He wants his code to recognize the billing-related error details for profiles by their exact string, since a single wrong character would make the match fail.

The User Profiles API on the Claude platform, which lets a platform register the end customers it serves so that each request can name who it is for, defines an object called `UserProfileBillingNotAuthorizedErrorDetails`. It carries one field, `error_code`, with a fixed value:

```
error_code: "user_profile_billing_not_authorized"
```

Lucas compares `error_code` against `"user_profile_billing_not_authorized"`, written in lowercase with underscores between the words. The string differs in form from the object's own name, which is written in capitalized words with no separators and ends in `ErrorDetails`.